An `anthropic_workspace` resource applied on Claude Platform on AWS creates its workspace in the `aws_region` of the Anthropic Terraform provider block. Below, the workspace is created in `us-west-2`. Using the new workspace takes a second configuration: apply this one, then write the new workspace's ID as `workspace_id` in the second configuration's provider block.

```hcl
provider "anthropic" {
  platform       = "aws"
  aws_region     = "us-west-2"
  aws_account_id = "123456789012"
  workspace_id   = "wrkspc_01AbCdEf23GhIj"
}

resource "anthropic_workspace" "research" {
  name = "research"
}
```